Strict tool use and structured outputs both narrow what server-side fallback can promise. Server-side fallback is in beta on the Claude Messages API, where it normally runs a refused request again on another model. A request that uses either of these schema features can come back as a refusal with no further fallback attempt. Setting `fallbacks` on such a request is therefore no substitute for code that handles a `stop_reason` of `refusal`.